**Q: Claude Desktop on our company gateway says "Auto mode can't check actions in this session" and keeps asking me to approve things. Auto mode already screened these, so I can just click through, right?**

No, nothing has screened them. That message means Claude Code's built-in safety check has ended, so Code now asks you to approve the actions the check used to review. Read each one before selecting **Allow once**. Selecting **Deny** ends the turn. In some cases you aren't asked at all: in a task, in a scheduled task, and where Auto mode block rules are set, Claude Desktop refuses these actions. Let whoever manages Claude Desktop on third-party (3P) or your LLM gateway know about the message.